`cma-dispatcher preflight`, the install check for Claude Managed Agents sandboxes on Kubernetes, is a one-time pass each time you invoke it. Nothing repeats its checks while the dispatcher is running. Run it again after any change to the cluster, to its network plugin, to the Agent Sandbox controller, or to the settings of the `cma-sandboxes` Helm chart.